An IAM policy on Claude Platform on AWS can let a principal archive a Claude Managed Agents memory store while withholding the right to delete it, since the two calls have separate actions. `POST /v1/memory_stores/{id}/archive` needs `ArchiveMemoryStore`, and `DELETE /v1/memory_stores/{id}` needs `DeleteMemoryStore`. Other operations are split just as finely. On the collection `/v1/memory_stores`, `POST` maps to `CreateMemoryStore` and `GET` to `ListMemoryStores`. On `/v1/memory_stores/{id}`, `GET` maps to `GetMemoryStore` and `POST` to `UpdateMemoryStore`. CloudTrail logs every memory store call as a Data event.